Zoom scope errors depend on the particular endpoint being called, so diagnosing one requires a record of that call. The details to collect are the HTTP method plus path, such as `GET /v2/users/me/token?type=zak`; Zoom's complete error response body; and the `scope` string of the token, when the token response includes one. Collecting them is the second triage step, "Confirm the Exact Endpoint and Operation", in the Token and Scope Troubleshooting guide of the partner-built Zoom plugin for Claude.